The generator-verifier pattern, a multi-agent design in which a generator agent produces output and a verifier agent accepts or rejects it, rests on an assumption: generation and verification are separable skills. Anthropic's April 2026 article on coordination patterns lists this as a limitation. If evaluating a creative approach is as hard as generating one, the verifier may not reliably catch problems.